"Finish Setup" is a label that the button on the Claude page in the Google Cloud console can show in place of "Open Claude Console" for Claude Models on Google Cloud (Anthropic managed). It means that your Anthropic organization exists but its setup isn't complete. The fix is for an administrator to finish the organization details form.